An eval only notices a break where it has a task placed to catch it, so a dropped handoff between agents goes unseen on a chain with no task. Before anything is changed, the person is therefore shown each chain of agents and each type of break that lacks coverage, paired with a proposed task and ordered so that gaps affected by the next change lead. This list belongs to the Found part of the post-baseline check-in in anthropics/single-agent-loop-kit, Anthropic's kit for moving subagents into one agent loop.